After a two-minute setup, a defense associate gets a draft whose style does not match how his firm writes. He wonders whether something went wrong.

The likelier cause is a default. On the quick start path, the `/cold-start-interview` skill of Anthropic's litigation-legal plugin (claude-for-legal repository) asks only Part 0, covering role, practice setting and integrations, plus the path branch. It writes the configuration with `[DEFAULT]` markers on everything else, using defaults for risk calibration, house style and case-theory scaffolding.

The closing message of that path anticipates his problem: "When a skill's output feels off, that's usually a default you should tune — it'll tell you which." Since house style was among the defaulted items, he can replace it by redoing that one part with `/litigation-legal:cold-start-interview --redo <section>`.